**Pointing a plugin's server definition at bundled files**

To launch a bundled script as an MCP `stdio` server in a Claude Code plugin, put a `${...}` path reference in `command`, `args`, or `env`. LSP servers accept it in those three fields and in `workspaceFolder`, while MCP servers of type `http`, `sse`, or `ws` accept it in `url`, `headers`, and `headersHelper`. A `stdio` or LSP process can also read the install path, data directory, and project root from its environment, under the names `CLAUDE_PLUGIN_ROOT`, `CLAUDE_PLUGIN_DATA`, and `CLAUDE_PROJECT_DIR`.

```json
{
  "mcpServers": {
    "telegram": {
      "command": "node",
      "args": ["${CLAUDE_PLUGIN_ROOT}/server.js"]
    }
  }
}
```